# Planning memo: time and cost limits for long Claude turns

**Context.** Our course-authoring service asks Claude Opus 5.6 (`claude-opus-5-6`) for full training manuals through the Claude API. A manual can exceed what one request allows, so we enable Resumable Messages, a beta feature that needs the `resumption-2026-10-08` header. A paused response returns a resumption token, and we send it back to continue the same turn.

**Model.** On the Claude API, support covers Claude Opus 4.8 and Claude 5 and later models, which includes our choice. An earlier model would accept the same request, yet it could pause only directly after a server tool call or result. Our manuals use no server tools, so an earlier model would have no point at which to pause.

**Time per request.** Our job runners can't hold a request for 60 minutes. The remedy is to shorten the server timeout, one of the stops at which the API can pause a turn, so that the pause arrives sooner. If a client limits the time of a whole request, that limit has to be at least as long as the server timeout, so that the client waits for the response.

**Cost per turn.** Each resuming request counts the earlier output of the turn as input. The chapters written in the first request are therefore input to the second request, and to every request after it. The API bills each request that it serves, retries included.

**Limit per turn.** A turn can pause many times, so the application needs a limit of its own. Our runner tracks each turn against a budget that we set, and it stops resuming when the budget is reached, even if the latest response still offers a token of type `available`.